An application that needs sentiment scores, category labels or a character's traits as parseable JSON can get them from Claude through tool use. The developer writes a custom tool and describes the desired JSON in the tool's `input_schema`, the field that defines the shape of the tool's input. That schema guides Claude toward well-structured output the program can parse directly. This approach is the subject of the Claude Cookbook recipe "Extracting structured JSON using Claude and tool use" (April 3, 2024), which uses Python and `claude-haiku-5-5` with tools such as `print_sentiment_scores`, `print_classification` and `print_all_characteristics`.